**Q: Our `anthropic_rate_limits` output shows friendly names like `Claude Sonnet 4.x`. Those are permanent, so I can key my Terraform logic on them, right?**

They aren't permanent. That value is `display_name`, the human-readable name of a model group, and Anthropic's Terraform provider describes it as for display only; it may change. The group's `id` is the value that never changes, so use that as the key.

Only `items.group.model_group` has a `display_name`. The other group types (`batch`, `files`, `skills`, `token_count` and `web_search`) have just an `id`.

```hcl
data "anthropic_rate_limits" "models" {
  group_type = "model_group"
}

output "group_names" {
  value = { for item in data.anthropic_rate_limits.models.items :
    item.group.model_group.id => item.group.model_group.display_name }
}
```